`mcp.max_result_bytes` set to `102400` keeps the old 100 KiB limit on a stored result when self-hosted Claude Managed Agents is upgraded from 0.16.0 or earlier and agents use MCP servers. The setting protects a rollback, after which a larger result can end its session permanently. Remove it when you're sure that you'll keep 0.20.0 and your servers have enough memory for results of up to 8 MiB.